**Is `https://api.example.com:8443/v2` a valid entry for the host list, or does it need trimming?**

Trim it down to `api.example.com`. In Claude Managed Agents (beta), a cloud environment defines the sandbox your agent runs in, and under `limited` networking the `allowed_hosts` list names the hosts that sandbox may reach. Each entry is either a bare hostname or a wildcard pattern like `*.example.com`. Leave out the URL scheme, the port and the path. The field is spelled `allowedHosts` in the Java and PHP SDKs and `AllowedHosts` in C# and Go. In Python:

```python
environment = client.beta.environments.create(
    name="partner-api",
    config={
        "type": "cloud",
        "networking": {
            "type": "limited",
            "allowed_hosts": ["api.example.com", "*.example.org"],
        },
    },
)
```